Adding advanced features faster than would otherwise have been possible is the result Anthropic reported, on September 28, 2026, for one team using Claude Managed Agents. That team had built agents that take on tasks, draft deliverables and work next to people inside projects. The company is Asana, and its agents are called AI Teammates.